**Tags taught by the `hwchase17/xml-agent-convo` prompt**

`hwchase17/xml-agent-convo`, the LangChain hub prompt used in the Claude Cookbook's March 14, 2024 Python tutorial on RAG agents (langchain 0.1.11), instructs the model in an XML protocol. To call a tool, the model uses `<tool></tool>` and `<tool_input></tool_input>`. The result comes back in `<observation></observation>`, and the finished reply goes between `<final_answer></final_answer>` tags. The prompt includes this example:

```xml
<tool>search</tool><tool_input>weather in SF</tool_input>
<observation>64 degrees</observation>

<final_answer>The weather in SF is 64 degrees</final_answer>
```